Someone looking in the Claude marketplace for Adobe Creative Cloud tools will find them gathered in a single plugin. Its coverage spans image work, vector work, design, and video, and all four areas are named in the description that heads its listing. That plugin is called Adobe for Creativity.